A reviewer is handed a rewritten module and asks how anyone can claim it matches the original when the original never ran on the developer's machine. The Code Modernization plugin's `modernize-transform` command has a rule for this case. When the legacy code cannot build locally, dual execution (running old and new code on the same inputs) is off the table.

The tests then assert against recorded traces and golden-master fixtures, meaning real production outputs, captured reports and examples confirmed by a subject-matter expert (SME). Claude is told to state this in the plan and again in `TRANSFORMATION_NOTES.md`, with wording such as "equivalence is trace-based; legacy was not executable here". The purpose is that reviewers know how strong the proof is. The reviewer can open the notes file, find that statement and weigh the evidence accordingly.